**Q: Checking my understanding: a prompt to Claude is gone when the conversation ends, but a Skill carries over to later ones?**

That's right. The comparison table in Anthropic's guide "Skills explained" (March 5, 2026) lists the persistence of prompts as a single conversation, while Skills, which are folders of instructions, scripts and resources that Claude loads when relevant, persist across conversations. The table covers three other building blocks as well. Projects, the workspaces with their own knowledge bases, persist within the project. Subagents, the specialized assistants that handle delegated tasks, persist across sessions. MCP (Model Context Protocol), which links Claude to external tools and data, is described as a continuous connection.